**Which API key do I need to manage MCP tunnels? Also, I'm an org developer and can't edit them in the Claude Console.**

An API key isn't the right credential here. MCP tunnels on Claude Platform are managed with an access token that has `workspace:manage_tunnels`, and you obtain that token through Workload Identity Federation. Build your automation around getting that token.

The Console behavior follows from your role. Managing tunnels in the Claude Console requires the admin organization role. As an organization developer you can view tunnels there, but you can't change them, so ask an organization admin to make Console edits.